**`<public_url>/oauth/callback`: the Claude apps gateway redirect URI**

`<public_url>/oauth/callback` is the authorized redirect URI to set on the OAuth client for Claude apps gateway, the private endpoint that Claude Code developers sign in to through an OpenID Connect identity provider. `<public_url>` stands for the value of `listen.public_url` in `gateway.yaml`. Update the client before the first sign-in. With the hostname from the worked AWS example on ECS Fargate, the URI is:

```
https://claude-gateway.internal.example.com/oauth/callback
```